**Cleaning out `~/.claude` by hand: what shouldn't I delete?**

*There's a bunch of stuff in there I don't recognize. I assume it's all cache, so can I just remove anything that isn't my settings?*

Not everything is cache. Depending on the features you use, `~/.claude/` holds files beyond Claude Code's documented application data such as transcripts and prompt history. Among those extra files, caches and lock files are safe to delete. These state files should stay:

- `.credentials.json` holds your login credentials.
- `agent-memory/` holds subagent memory.
- `jobs/` and `daemon/` hold background session state.

If your goal is to clear the state Claude Code holds for one project, `claude purge` does that, printing its deletion plan and asking for confirmation before removing anything.